# Code review: reading Claude thinking blocks in Python

A teammate submitted this call to the Claude Messages API, written with the Anthropic Python SDK. It was meant to log a summary of Claude's thinking and then the answer.

```python
import anthropic

client = anthropic.Anthropic()

response = client.messages.create(
    model="claude-opus-5-6",
    max_tokens=16000,
    thinking={"type": "adaptive"},
    messages=[{"role": "user", "content": "Plan a no-downtime move of a 2 TB orders table."}],
)
print(response.content[0].thinking)
print(response.content[1].text)
```

**Comment 1: the summary will be blank.** The `display` field of `thinking` decides what each `thinking` block returns. With `"summarized"`, the block's `thinking` field holds a summary, and with `"omitted"`, the field is empty. Claude 4.7 and later models, which include Claude Opus 5.6, default to `"omitted"`, as does Claude Mythos Preview. Only Claude 4.6 and earlier models default to `"summarized"`. Set the field explicitly.

**Comment 2: the indexes are unsafe.** In adaptive thinking, Claude Opus 5.6 can skip thinking on a request that doesn't need it, and then no `thinking` block is returned. Branch on `block.type`.

The revised version fixes both problems:

```python
response = client.messages.create(
    model="claude-opus-5-6",
    max_tokens=16000,
    thinking={"type": "adaptive", "display": "summarized"},
    messages=[{"role": "user", "content": "Plan a no-downtime move of a 2 TB orders table."}],
)

for block in response.content:
    match block.type:
        case "thinking":
            print(f"\nThinking summary: {block.thinking}")
        case "text":
            print(f"\nResponse: {block.text}")
```

**Comment 3: a note for later turns.** If `display` ever goes back to `"omitted"`, don't filter out the blocks that look blank. A `thinking` block is passed back to the API even when its `thinking` field is empty.